The week after a backup was busy at a moving company. Its developer archived an old quote-writing agent, adjusted an environment, and updated a vault credential in self-hosted Claude Managed Agents. Then a rollback forced a restore of that backup, and he expected his edits to carry over.

None of them do. Restoring returns agents, environments, vault credentials, and sessions to the state that they had in the backup. Each later change has to be repeated against the restored server, so the quote-writing agent must be archived again, and the other edits must be redone too.

The time for this is right after the old server starts without its sandboxes, with a client pointed at the server in a second terminal. If he replaced or removed a vault credential since the backup, he also revokes the earlier one at the service that issued it.